**Why deleting only the named block fails again**

Deleting just the one block that a Claude API prefix check error points to brings the 400 back, now pointing at the following invalid block. On `claude-opus-5-5` and other preserved-thinking models, the manual cure for "bound to a different conversation" is wider: cut the named block plus all later reasoning, leave the rest of the content intact, resend, and never restore what you cut. The later reasoning to cut is each block of type `thinking` or `redacted_thinking`. If your history has system-role messages or consecutive same-role messages, strip those types everywhere.